**Developers left out of every upstream group**

When all upstreams (inference destinations) of a Claude apps gateway are restricted by `groups`, a feature needing Claude Code v2.1.314 or newer on each replica, a developer outside all those groups has nowhere to go, and no provider is called. There are two remedies: put the developer in one of the listed groups at the identity provider, or define an upstream that has no `groups` list. Until then the developer sees:

```text
API Error: 400 you aren't in a group that can use this gateway. Ask your administrator to add you to one
```